Sandbox token delivery in Linked billing (Claude Platform OAuth, beta) moves each refreshed customer access token from your servers to the agent that uses it. The job has two sides. Your back end sends every new token into the sandbox over a channel that you build yourself. Code inside the sandbox, running as the agent's user, receives the token and writes it to the credentials file on disk. One timing condition applies to the write: the token must have more than 30 seconds left before its `expires_at`, the expiry time stored with it.